**Q: I've been stopping Claude Code after every step to run tests and read the diff before it continues. A colleague says that's overkill. Am I in line with Anthropic's advice?**

Yes. Anthropic's guide on scaling agentic coding recommends validating at each checkpoint: after each implementation step, run the tests and review the code changes. You don't have to interpret the output alone, since the guide notes that Claude Code can help analyze test results and identify issues. It attaches a condition, though. Users should not let Claude Code move forward until the current functionality is solid. The practice belongs to the test-driven development workflow that the guide recommends.